Two engineers open the same `packages/shared/` folder to Claude Code, and both see it edit files there. Only one of them sees Claude use that folder's skills, the on-demand procedures stored in `.claude/skills/`. They suspect a broken install.

The difference comes from how each added the directory. Claude Code offers the `additionalDirectories` setting, the `--add-dir` flag and the `/add-dir` command. All three let Claude read and edit files, but they differ in what else loads:

| Added with | CLAUDE.md and `.claude/rules/` | Skills |
| :- | :- | :- |
| `additionalDirectories` | No | When set in `.claude/settings.local.json`, in v2.1.349 or later |
| `--add-dir` or `/add-dir` | Only with `CLAUDE_CODE_ADDITIONAL_DIRECTORIES_CLAUDE_MD` set | Yes |

The engineer who saw skills had launched with `claude --add-dir ../shared`. The other relied on the setting in the committed `.claude/settings.json`, which gave file access without the skills.